An event planner, Luca, is building a skill on Claude.ai that produces seating charts as spreadsheets. The test runs are done, but no review window appears on his screen, and he needs some way to see the results.

The Claude.ai instructions of the skill-creator skill (from Anthropic's anthropics/claude-plugins-official repository) handle this case. When Claude can't open a browser, for example because Claude.ai's VM has no display or Claude is on a remote server, it skips the browser reviewer entirely. Instead it presents results in the conversation, showing the prompt and the output for each test case.

When the output is a file Luca needs to see, such as a .docx or .xlsx, Claude saves it to the filesystem and tells him where it is so he can download and inspect it. Feedback is requested inline: "How does this look? Anything you'd change?"